**The Agent SDK's bundled Claude Code binary and version minimums**

An Agent SDK package bundles a Claude Code binary, and the API checks that binary's version when it makes a request. If the version is below the minimum for the selected model or for the organization, the request fails with a 400 and the code `claude_code_version_too_old`. Outside a self-hosted environment, the fix is to upgrade the SDK package and then restart the application. An application shipped as a compiled single-file executable must be rebuilt.